A `role: "system"` message has one forbidden position after Claude API on-demand compaction (beta `compact-2026-09-04`): between the `compaction` block and the kept turns, which are the turns left unsummarized. Placed there, it breaks the thinking in those turns. When instructions or tool changes need re-declaring, the order is the block, the kept turns, the new `user` turn, and then the system message.